**Design note: read, change and remove operations in an admin tool**

Our admin tool wraps four beta resources of the Anthropic Rust SDK, all under `client.beta().organization()`. They fall into two shapes.

**Organization-wide settings need no ID.** `compliance_settings()` uses the fixed path `/v1/organizations/compliance_settings`, where `retrieve(ComplianceSettingRetrieveParams)` reads with `GET` and `update(ComplianceSettingUpdateParams)` writes with `POST`. Awaiting either gives `BetaComplianceSettings`. `ip_allowlist()` follows that pattern at `/v1/organizations/ip_allowlist`: `retrieve(IpAllowlistRetrieveParams)` is the `GET`, `update(IpAllowlistUpdateParams)` is the `POST`, and `BetaIpAllowlist` comes back from each. These two resources have just those two methods, so the tool offers "show" and "change" commands for them and no removal command.

**Workspace entries need two IDs.** `workspaces().members()` reaches one member at `/v1/organizations/workspaces/{workspace_id}/members/{user_id}`, and `workspaces().service_accounts()` reaches one service account at `/v1/organizations/workspaces/{workspace_id}/service_accounts/{service_account_id}`.

| Tool command | Verb | Member method and result | Service account method and result |
| --- | --- | --- | --- |
| show | `GET` | `retrieve(MemberRetrieveParams)`, `BetaWorkspaceMember` | `retrieve(ServiceAccountRetrieveParams)`, `BetaServiceAccountWorkspaceMember` |
| change | `POST` | `update(MemberUpdateParams)`, `BetaWorkspaceMember` | `update(ServiceAccountUpdateParams)`, `BetaServiceAccountWorkspaceMember` |
| remove | `DELETE` | `remove(MemberRemoveParams)`, `MemberRemoveResponse` | `remove(ServiceAccountRemoveParams)`, `ServiceAccountRemoveResponse` |

**Decisions.** Because `retrieve` and `update` return the same type in all four resources, one display function per resource serves both commands. Removal gets a separate output path, since it returns `MemberRemoveResponse` or `ServiceAccountRemoveResponse`. Our request logger labels a `POST` on any of these four paths as an update.